A freelance consultant is about to add paid tiers to a client's booking application, using a plugin for Claude. She likes to know what she is installing, and she has a specific question: which parts run on her laptop, and which parts reach out to an address on the internet?

For Pmitz, the Claude Marketplace plugin that adds subscription plans, feature access and usage limits to an application, the "What's included" list spells this out. It names two components that differ in where they work. Pmitz Local runs on your computer, which in her case is the laptop. Pmitz Sandbox connects to pmitz-mcp.web.app.

She can therefore answer her own question by component. The part that runs on her machine is Pmitz Local, and the part listed as connecting to an outside address is Pmitz Sandbox, whose address is pmitz-mcp.web.app.